A marketing director learns that her freelance copywriter drafts much of his work with AI tools. The contract transfers every right in the deliverables to her company, so she asks counsel whether ownership is settled.

The `ip-clause-review` skill, from the `ip-legal` plugin in Anthropic's claude-for-legal repository, treats it as uncertain. It says that *Thaler v. Perlmutter* and the Copyright Office's 2023 AI registration guidance suggest AI-generated works without any human authorship may not be copyrightable, while adding that the boundaries remain unclear and the area is evolving.

The consequence for her contract follows from a simple point in the skill: an assignment clause can only convey rights that exist. If a contractor uses AI for substantial portions of the deliverables, the copyright status of those portions is uncertain, however well the clause is drafted. The skill tags the issue for verification against current Copyright Office guidance and case law.